At an escape-room chain, the engineers watch how heavily the hint bot is used, while the accountant cares about what it costs. Each wants an automated feed of one number and has no use for the other.

The Usage and Cost Analytics API on Claude Platform on AWS suits this split, because its two routes are governed by different IAM actions:

```text
GET /v1/organizations/analytics/usage   ListAccountUsage
GET /v1/organizations/analytics/cost    ListAccountCost
```

The engineers' role is allowed `aws-external-anthropic:ListAccountUsage`, and the accountant's role is allowed `aws-external-anthropic:ListAccountCost`. These should be custom policies that name the action, since the `List*` wildcard in a managed policy such as `AnthropicReadOnlyAccess` matches both names. Calls to either route are recorded in AWS CloudTrail as Data events.